**Two recorded runs of the support-desk example, compared**

The repository anthropics/single-agent-loop-kit keeps two real runs of its runbook on the support-desk example. Each pairs a baseline, the system as it started, with v1, the system after one change. Both used `KIT_MODEL=claude-opus-5` and had no harness errors.

| | First run | As-tool run |
| --- | --- | --- |
| Date | 2026-10-08 | 2026-10-09 |
| Change in v1 | The returns fold | `diagnostics` called as a tool (step 4) |
| Tasks scored | Twelve, t01 to t12 | Seventeen, t01 to t17 |
| Graded rows per full variant | 24 | 34 |
| Diff | `fold-returns.diff` | `as-tool-diagnostics.diff` |
| Edits after the run | Two | One |

Claude Code worked from the runbook prompt both times without seeing `ANSWER-KEY.md` or `single_loop/`. For the as-tool run it also did not see the first example run, and the person departed from the prompt in one respect, asking for the single `diagnostics` change instead of the returns fold.

The later edits differ. In the first run, the made-up retailer's name was swapped for Tamberwick Home throughout, including inside the results, traces and diff, and the measured results and findings were removed from the write-up and `plan/PLAN.md`. The as-tool run had only the second kind of edit. Its results, traces, `run.json` files and diff stand as the run produced them.

The as-tool records were also regraded on 2026-10-09. All 84 scored rows were graded again from their traces by the grader as it stood that day, which is stricter about extra writes than the one used during the run, and every grade came out the same.

The eval has nineteen tasks now, more than either run was scored on.